A host application that displays interfaces from Model Context Protocol (MCP) servers benefits from fetching a UI template before a tool runs, from caching presentation apart from tool results, and from having UI available for security review. All three follow from declaring the interface ahead of time and having each tool point to it in metadata. MCP Apps adopted this design as predeclared resources under the `ui://` URI scheme. The choice is recorded in SEP-1865, which was created on 2025-11-21 and has Final status, so it doesn't reflect protocol changes made after finalization.